After switching projects, Rosalind no longer needs an old deployment plugin in Claude Code. It had been holding `secrets-vault`, a plugin she still uses, at version 2.1.0 through this entry in its `dependencies` array:

```json
{ "name": "secrets-vault", "version": "=2.1.0" }
```

She wonders whether she must remove and reinstall `secrets-vault` to start getting newer releases again.

That isn't needed. A version constraint belongs to the plugin that declares it. When a user uninstalls the last plugin that constrains a dependency, the dependency is no longer constrained to a version range, and it resumes tracking its marketplace entry on the next update.

The word "last" matters. If another installed plugin also sets a range on `secrets-vault`, that range continues to apply after Rosalind uninstalls the deployment plugin. She can check the installed version afterward with `claude plugin list`.